Monday's prompt update made a subtitle-editing assistant too terse, and by Wednesday the team wants to revert everyone to last week's wording. Many editors' sessions began last week and continued successfully after Monday, so going back to the original looks harmless.

For sessions that rely on preserved thinking on the Claude API, it is not. Each `thinking` block carries a signature recording the conversation before it, and the prefix check confirms on replay that this is unchanged. The newest blocks in those sessions were produced after Monday's `system` was sent, so restoring the older text makes them invalid. The same applies to an older `tools` list.

Keep sending each running session the `system` and `tools` of its last successful request, and use the restored wording for new sessions. Safety changes and required deletions of secrets, injected text or personal data still reach running sessions.